**`x-zm-signature` and `x-zm-request-timestamp`**

`x-zm-signature` and `x-zm-request-timestamp` are the two headers on Zoom webhook requests that are used for request signature verification, the check that each request is from Zoom. The first holds the request signature and the second holds the request timestamp. In the webhook verification reference of the partner-built Zoom plugin for Claude, the Node.js function `verifyWebhook(req)` begins by reading them:

```javascript
const signature = req.headers['x-zm-signature'];
const timestamp = req.headers['x-zm-request-timestamp'];
```